**Claude Skills and time spent on financial documents**

Claude Skills for Excel, PowerPoint and PDF let Claude create financial files such as models, presentations and reports. The first key takeaway of the Claude Cookbook notebook "Claude Skills for financial applications", published October 15, 2025, is that Skills dramatically simplify financial document creation: what would take hours manually takes minutes. The notebook's examples run on `claude-sonnet-5-5` through the Anthropic Python SDK.